# Decision guide: who handles conversations under each Claude Desktop on 3P provider

In Claude Desktop on third-party (3P), the choice of inference provider decides who handles conversation data. The app's telemetry settings play no part in it.

| Provider | Handling of conversation data |
| - | - |
| Google Cloud's Agent Platform | Governed by the cloud provider |
| Amazon Bedrock | Governed by the cloud provider |
| Microsoft Foundry | Anthropic operates the Claude models and handles the data as an independent processor for Microsoft |
| Claude API | Conversations are sent to Anthropic |
| Claude Platform on AWS | Conversations are sent to Anthropic |
| Claude Models on Google Cloud (Anthropic managed) | Conversations are sent to Anthropic |

**Read the names closely.** Amazon Bedrock and Claude Platform on AWS follow different data paths. So do Google Cloud's Agent Platform and Claude Models on Google Cloud (Anthropic managed). In each pair, the first puts data handling under the cloud provider and the second sends conversations to Anthropic.

**Separate the destination from the handling.** For the first three providers in the table, the app delivers conversation content to the configured inference endpoint and nowhere else. On Microsoft Foundry, however, the Claude models behind that endpoint run in an Anthropic-operated service, so the content arrives on Anthropic-operated infrastructure.

**Don't expect the off switches to change the table.** Managed-configuration keys such as `disableEssentialTelemetry`, `disableNonessentialTelemetry`, and `disableAutoUpdates` control only the app's telemetry, update, and non-essential service connections. With Microsoft Foundry, the Claude API, Claude Platform on AWS, or Claude Models on Google Cloud (Anthropic managed), conversation content reaches Anthropic-operated infrastructure whichever of those keys are set.